Lucas, a freelance web developer, runs `/compact` three times in a row in Claude Code and it fails each time. The message that started it had a second half he skipped over:

```text
Prompt is too long · automatic compaction failed: <the underlying error>
```

This form means Claude Code already ran automatic compaction (summarizing the conversation to free space) on this turn, and the attempt failed on a different error, such as an unavailable model or an authentication failure. The text after the colon names that error. Lucas needs to resolve it first, because `/compact` fails on the same error until he does.

On older versions the clue was missing. Before v2.1.229, a failed automatic compaction surfaced only `Prompt is too long`, without the cause.